**Full coverage in tres-erp-rule-suggestions**

Full coverage is the standard that tres-erp-rule-suggestions, a skill in the TRES Finance plugin for Claude Code, sets for a crypto organization's ERP rule set. A transaction can match several rules, each setting different account fields. For coverage to be full, every transaction should hit at least one inventory rule (asset-specific or catch-all), one income or expense rule, a fee rule and a gain/loss rule.